**Q: I assumed `allowedAdminConsoleOrgUUIDs` restricts every other organization's settings as soon as Claude Code supports it. Is that right?**

Not quite, because two versions are involved. Claude Code 2.1.336 is the first release that reads `allowedAdminConsoleOrgUUIDs` at all. The limits on other organizations arrive one version later: from Claude Code 2.1.337 on, a computer with this managed setting limits the server-managed settings of any organization whose ID isn't in the list. On versions before 2.1.337, an unlisted organization's server-managed settings apply in full, with none of those limits. So if you're relying on unlisted organizations being held back, developers on these computers need 2.1.337 or later, not just 2.1.336.